Teams reach Claude through different platforms: Microsoft Foundry, Claude Models on Google Cloud (Google managed or Anthropic managed), Claude Platform on AWS, Amazon Bedrock including bedrock-runtime, or the Claude API directly. On all of them, an application can catch a declined request, which returns `stop_reason: "refusal"`, and pass it to a second model from its own code. That technique, retrying a refused request on another model, is marked stable on every one.